**How can my code tell that a stopped Claude response came back without a resumption token?**

Inspect the stop details. With Resumable Messages (beta, header `resumption-2026-10-08`), a resumption token is the value used to continue a stopped turn. When a response stops at `max_tokens`, `server_timeout`, or `pause_turn` with no token, `stop_details` holds a `resumption` field of type `unavailable`.

Naming differs by SDK language:

| SDK | Stop details | Field inside |
|---|---|---|
| Java, PHP | `stopDetails` | `resumption` |
| C#, Go | `StopDetails` | `Resumption` |
| Others | `stop_details` | `resumption` |

Don't infer from the stop reason alone that a token exists. Any of those three stops can come without one, so check for the `unavailable` type first.